A developer tuning a floor-plan generator on the Claude API opens his eval report and finds only links to conversation files, with no drawings. He considers dropping the file references, or swapping in absolute paths, since nothing seems to display them.

He is using the lite report of the Claude API eval hill-climbing workflow. The lite report renders no artifacts. It links each trace file, the saved conversation for one case and repetition. The user and the analyzer, which reads transcripts between rounds to propose changes, open the referenced files directly.

The references are therefore still needed. Each attachment's `ref` should be relative to the flow root, whichever report is in use:

```json
{"role":"assistant","content":"...","attachments":[{"kind":"svg","ref":"v2/out/case_3.svg"}]}
```

With the lite report, he opens `v2/out/case_3.svg` from the flow root. The full viewer uses that same path to show the drawing inline below the turn.